An associate advisor is preparing a family's quarterly review, and six small holdings fail to match on the risk platform. She dreads answering six separate prompts, or losing the risk figures altogether.

Neither happens under the `/pre-meeting` skill of Claude for Financial Advisors, Anthropic's plugin. However many positions come back `ambiguous` or `none` from the security search, the skill treats them as one question, and never as a reason to skip the analytics. Claude is told to list them together, each with its value, and state their total. She can answer for all of them at once ("leave them all out" is a complete answer) or name a proxy security for any of them. The analytics then run on the rest, with the total visibly adjusted and each excluded position named in the prep document's Data Note.